**Q: I reused the namespace of a removed Claude Enterprise MCP tunnel install, created `tunnel-connect`, and only then spotted older Secrets in there. What now?**

A: Move to another install name. The tunnel stack's setup component keeps a certificate authority (CA) that it finds in the namespace, so leftover Secrets matter. The `AlreadyExists` error that `kubectl` reports for a reused namespace is harmless only when this list shows no Secret of the old install from before the connect token step:

```bash
kubectl -n mcp-tunnel get secrets
```

Your list shows one, so pick a different name that contains `mcp-tunnel` and repeat the connect token step with it: create the namespace, then the `tunnel-connect` Secret. Delete the `tunnel-connect` Secret that you just created in the old namespace. Use the new name in the rest of this Helm install's commands.